# Questions and answers: can I link my own Microsoft account to Claude?

**My address is an old Hotmail or MSN one. Does it count?**
Yes. In its changelog entry "Connect a personal Microsoft account to Claude", Anthropic named Outlook.com, Hotmail, Live, and MSN accounts as the ones that individual users can connect. Doing so links Outlook and OneDrive to Claude.

**Is the Free plan included?**
It is. Free is one of the four plans on which the personal connection works, together with Pro, Max, and Ultra.

**Does an administrator have to be involved?**
No admin is needed for a personal Microsoft account.

**Why can't I see the option on my Team plan?**
Claude doesn't show the personal account option to Team or Enterprise plans.

**Where is the connection made?**
It is made on the web. The link to Microsoft is the Microsoft 365 connector, which you add in Connectors. Its dialog presents "Personal account" and "Work or school account", and the first of these is the one to pick for your own Outlook.com, Hotmail, Live, or MSN account.

**I mostly use Claude on my phone. Will it work there?**
Yes, once the web step is done. With the Microsoft 365 connector added on the web under "Personal account", the connector also works in Claude for iOS and Android. A Max subscriber with a Live account, for example, would add the connector on the web first and could then use it from an Android phone.